**Claude Desktop on a distribution that is too old**

Ubuntu 20.04 ships version 2.31 of the `libc6` package, which is below what the Claude desktop app's Linux beta package requires. Moving to Ubuntu 22.04 or later, or Debian 12 or later, resolves the problem. A distribution that is too old shows up during installation: apt halts with `The following packages have unmet dependencies` or `Unsatisfied dependencies`, and the dependency it lists is `libc6 (>= 2.34)`.